In a chat window, a person asks "What is quantum computing?" and the AI replies with a definition. The Anthropic Python SDK models an exchange with Claude on Vertex AI in the same way. Human-written content going into Claude is called a user message, while content that Claude produced and returned is called an assistant message. The history made of these two types is passed to `client.messages.create` in the `messages` parameter:

```python
message = client.messages.create(
    model="claude-haiku-4-5@20251001",
    max_tokens=1000,
    messages=[{"role": "user", "content": "What is quantum computing?"}]
)
```

Here `client` is an `AnthropicVertex` instance.